Lena's shell holds several service credentials, and she would like the commands and tools Claude Code launches not to inherit them. So far she has used a wrapper script that unsets variables from a hand-kept list, which goes stale whenever someone adds a key.

Claude Code offers a built-in scrub. When `CLAUDE_CODE_SUBPROCESS_ENV_SCRUB` is `1`, it strips credentials from the environments of the subprocesses it starts, such as Bash commands, hooks, and stdio MCP servers. A credential is recognized by its variable name or by its value.

```bash
export CLAUDE_CODE_SUBPROCESS_ENV_SCRUB=1
claude
```

The scrub leaves GitHub tokens and proxy settings in place, so subprocesses can still see those. For her automated runs with `claude-code-action`, the variable is set automatically when `allowed_non_write_users` is configured.